The **Connect storage** dialog in the Claude Console supplies the setup file, and the commands that run it, for customer-owned storage on Amazon S3. Customer-owned storage is the Enterprise Frontier Safeguards (beta) feature that keeps a workspace's Sealed Safety Data in a bucket in your own cloud account. Both the file and the commands appear at the dialog's **Create in AWS** step. Save copies of them while the dialog still offers them, because the Console no longer displays either one after **Test setup**, the dialog's check of your setup, has passed.